**Overriding or keeping Claude Code's decision on a tool call**

To keep the decision Claude Code would make, a mod's hook passes back the value of `await next(e)`, the call to the next handler in the chain. To substitute a decision, it returns an object like `{ decision: 'deny', reason }` or `{ decision: 'allow' }`, or an `ask`. An `allow` doesn't always win: certain permission rules and `PreToolUse` hook decisions stand against it, and in plan mode a call that isn't read-only (a file edit, for instance) can only get a stricter decision, never a looser one. These return values belong to the `tool.check` event.